A chess coaching service plans two things for its move to Claude Fable 5. It wants to cap the model's reasoning at a fixed allowance for each position, and it wants to show students the complete, unabridged reasoning behind every suggested move.

Neither plan fits. Claude Fable 5 and Claude Mythos 5 offer adaptive thinking as their only thinking type. Extended thinking budgets do not exist on these two models, so there is no fixed allowance to set. Their thinking output is summarized-only, so the service receives a summary of the reasoning and never the full text.

To trade intelligence against latency and cost on Claude Fable 5, the developer uses effort, the primary control for that balance: `high` as the default for most tasks, `xhigh` for the most capability-sensitive workloads, and `medium` or `low` for routine work.